The owner of a small landscaping company is hiring an office manager. Last time she hired, she chatted with each applicant about whatever came up, and afterwards she could not compare them fairly.

The interview-prep skill addresses this problem. It is part of the human-resources plugin in Anthropic's GitHub repository anthropics/knowledge-work-plugins. A skill is domain knowledge that Claude uses automatically when it is relevant. This one creates structured interview plans with competency-based questions and scorecards, and its aim is to evaluate candidates consistently and fairly.

The plugin is designed primarily for Cowork, Anthropic's agentic desktop application, and also works in Claude Code. It installs with two commands:

```bash
claude plugin marketplace add anthropics/knowledge-work-plugins
claude plugin install human-resources@knowledge-work-plugins
```

With it installed, she can ask Claude for an interview plan for the office manager role.